A general counsel has five minutes before a meeting and needs to know whether the company can deploy a vendor's AI tool. She wants to know where in the review to look.

The `/vendor-ai-review` skill in Anthropic's `ai-governance-legal` plugin (`anthropics/claude-for-legal` repository) has Claude produce a report titled "Vendor AI Review: [Vendor Name]". It records the document reviewed, the date, the use case(s) and the governance tier (Standard, Elevated or High). Six sections follow:

1. Bottom line
2. Term-by-term
3. AI addendum status
4. AI policy consistency
5. Recommended redlines
6. If they won't move

Her answer is in Bottom line: two sentences on whether deployment can proceed under these terms and what has to change first, then issue counts by severity (🔴 Critical, 🟠 Significant, 🟡 Note, 🟢 Aligned):

```markdown
**Issues:** [N]🔴 [N]🟠 [N]🟡 [N]🟢
```